An events agency lead, Priyanka, is reviewing access tiers for a Zoom integration. She asks her engineer exactly what each tier in the sample design may touch, and whether a coordinator could delete someone else's recording.

The sample comes from the authorization-patterns reference of the partner-built `zoom-plugin` in anthropics/knowledge-work-plugins. Its `ROLES` object, an example for one's own backend rather than Zoom's internal system, assigns OAuth scopes (named permissions) as follows:

- `admin`: `user:read:admin`, `user:write:admin`, `meeting:read:admin`, `meeting:write:admin`, `recording:read:admin`, `recording:write:admin`, `account:read:admin`, `account:write:admin`
- `manager`: `user:read:admin`, `meeting:read:admin`, `meeting:write:admin`, `recording:read:admin`
- `user`: `user:read`, `meeting:read`, `meeting:write`, `recording:read`
- `viewer`: only `meeting:read` and `recording:read`

Deleting any recording needs `recording:write:admin`, which only `admin` holds. A coordinator placed in `manager` could list recordings but would lack that scope.